**My MCP servers share the tunnel's Docker network. Does the second-project trick still work?**

*We run a Claude Enterprise MCP tunnel with Docker Compose, and our MCP servers are attached to the network of the tunnel's Compose project. I assumed that a second project started from the same directory would join that network too.*

It won't. The new Compose project gets a Docker network of its own, even though you start it from the same deployment directory. For that reason, the no-gap method (starting a second project before stopping the first) is ruled out when your MCP servers use the first project's network.

In your setup, use the standard Docker Compose deploy and accept the gap: the host takes no new requests until open calls end and the new tunnel client connects.